**`get_complete_response`: bounded continuation in Python**

`get_complete_response(client, prompt, max_attempts=3)` is a helper pattern for the Claude Messages API that joins partial answers. A `for` loop caps the number of requests, each sent with `max_tokens=4096`. Any `stop_reason` other than `max_tokens` breaks the loop, and the joined text is returned. Requests with Resumable Messages (beta) enabled should resume the turn instead.

```python
def get_complete_response(client, prompt, max_attempts=3):
    messages = [{"role": "user", "content": prompt}]
    full_response = ""

    for _ in range(max_attempts):
        response = client.messages.create(
            model="claude-opus-5-6", messages=messages, max_tokens=4096
        )
        full_response += next(
            (block.text for block in response.content if block.type == "text"), ""
        )
        if response.stop_reason != "max_tokens":
            break
        messages = [
            {"role": "user", "content": prompt},
            {"role": "assistant", "content": full_response},
            {"role": "user", "content": "Please continue from where you left off."},
        ]

    return full_response
```